The head of a customer support team collected opinions on Claude's answers in a shared spreadsheet that few agents filled in. Her company already sent telemetry from Claude Desktop to its own collector.

For third-party (3P) deployments where `otlpEndpoint` is set, Claude Desktop v20.3155.1 (2026-12-24) added Good response and Bad response buttons under Claude's replies in the Claude tab. Ratings and typed comments go to the organization's collector, whatever `otlpContentCapture` says, so she could read feedback there instead of in the spreadsheet. In that version, the way to remove the buttons was to set `otlpDesktopLogLevel` to `off`, which also stops export of the app's events. Version 20.10192.0 (2026-12-29) added `rateChatsEnabled`: setting it to `false` removes the buttons while the collector still gets the app's other events.